A developer moving a Model Context Protocol (MCP) client or server to specification version 2026-07-28 will find that two older pieces have been superseded: the `resources/subscribe` RPC and the HTTP GET endpoint. One request now replaces both. It opens a notification stream from server to client that stays open until the client cancels it, and its method name is `subscriptions/listen`.